Consider an MCP tunnel on Claude Platform (research preview) that was installed under Docker Compose with programmatic access, an explicit tunnel ID and a workspace-scoped federation rule. Getting it a new token uses every variable below; drop the `TUNNEL_ID` line if none was set at install, and the workspace line if the rule isn't workspace-scoped.

```bash
export TUNNEL_ID=tnl_...
export ANTHROPIC_FEDERATION_RULE_ID=fdrl_...
export ANTHROPIC_ORGANIZATION_ID=00000000-0000-0000-0000-000000000000
export ANTHROPIC_WORKSPACE_ID=wrkspc_...
export ANTHROPIC_IDENTITY_TOKEN=...
docker compose run --rm setup
export TUNNEL_TOKEN=$(sudo cat data/tunnel-token)
docker compose up -d cloudflared
```

Use your own organization ID and a newly minted identity token, and run from `mcp-tunnel/`. The prerequisite is a raised `--token-version` in `docker-compose.yaml`.